SEP-1034, a Final Model Context Protocol (MCP) proposal from 2025-07-22, uses an email reply tool to show why elicitation defaults help. Elicitation lets a tool request information on demand. Without it, the Python tool needs two list parameters, and an empty list could mean "no recipients" or "use defaults":

```python
def reply_to_email_thread(
    thread_id: str,
    content: str,
    recipient_list: List[str] = [],
    cc_list: List[str] = []
) -> None:
```

With elicitation, only `thread_id` and an optional `content` remain. The tool looks up the participants from the original thread and offers them as defaults in its elicitation request.